**Q: I just registered my app for Claude login and a friend tried it, but she couldn't get in. Did I break something?**

Probably not, if she isn't one of your test users. Every new Sign in with Claude app (the feature is in beta) begins in testing, and during testing only the app's test users are able to sign in.

Opening it to other people takes two steps: you publish the app, and Anthropic reviews it. Until then, do your trials with the app's test users, and plan for the review before you offer Claude sign-in more widely.